Omar, a site reliability engineer, is sketching which checks belong before a live rollout and which suffice elsewhere. He wants a sample split to start from for his Claude Code plugin.

`run-checks.md`, an example command in the plugin-dev plugin's command-development skill (anthropics/claude-plugins-official), lists four scripts for production and two for non-production environments. All six sit under `${CLAUDE_PLUGIN_ROOT}/scripts/`, where the variable provides a portable path to the plugin:

```markdown
**For production environment:**
- Full test suite: !`bash ${CLAUDE_PLUGIN_ROOT}/scripts/test-full.sh`
- Security scan: !`bash ${CLAUDE_PLUGIN_ROOT}/scripts/security-scan.sh`
- Performance audit: !`bash ${CLAUDE_PLUGIN_ROOT}/scripts/perf-check.sh`
- Compliance check: !`bash ${CLAUDE_PLUGIN_ROOT}/scripts/compliance.sh`

**For non-production environments:**
- Basic tests: !`bash ${CLAUDE_PLUGIN_ROOT}/scripts/test-basic.sh`
- Quick lint: !`bash ${CLAUDE_PLUGIN_ROOT}/scripts/lint.sh`
```

Production gets the full test suite, a security scan, a performance audit and a compliance check. Other environments get basic tests and a quick lint.